**Q: Can I build a feature in one terminal while Claude Code fixes a bug in another, without the two sets of edits clobbering each other?**

Yes, with git worktrees. A worktree is a separate checkout of the repository on its own branch. Start Claude Code in one by passing a name:

```bash
claude --worktree feature-auth
```

In a second terminal, run the same command with a different name. That starts an isolated parallel session, so the edits made in the two sessions don't collide.

There is one precondition. A worktree is created from an existing commit, so the repository must have at least one commit before you use `--worktree`.